**Time filters on List Review Cases**

Eight date-time query parameters restrict the Claude API's beta List Review Cases endpoint (`GET /v1/compliance/review/cases`) by time. `created_at[gt]`, `created_at[gte]`, `created_at[lt]` and `created_at[lte]` mean after, at or after, before, and at or before a given moment. `updated_at[gt]`, `updated_at[gte]`, `updated_at[lt]` and `updated_at[lte]` apply the same comparisons to the last change. One of them is deliberately loose: `updated_at[gte]` also returns cases slightly older than the time sent, so that a sync misses no change.

```
GET /v1/compliance/review/cases?created_at[lt]=2019-12-27T18:11:19.117Z
```